**Pre-launch checklist for a Python feature that streams Claude API output**

Use this list before shipping code built on `client.messages.stream()`, the Python SDK helper that delivers a response incrementally.

**Display**
- Every `print` of streamed text passes `flush=True`, which makes tokens visible right away.

**Timing**
- Timeouts are set to values that fit this application.

**Scope of error handling**
- `try:` begins before the `with` statement, so it covers both opening the stream and iterating over `text_stream`.
- Three handlers follow, with `anthropic.APIStatusError` in the final position.

```python
try:
    with client.messages.stream(
        model="claude-opus-5-6",
        max_tokens=64000,
        messages=[{"role": "user", "content": "Plan a vegetable garden"}]
    ) as stream:
        for text in stream.text_stream:
            print(text, end="", flush=True)
except anthropic.APIConnectionError:
    print("\nThe connection dropped. Try again.")
except anthropic.RateLimitError:
    print("\nRate limit reached. Wait, then try again.")
except anthropic.APIStatusError as e:
    print(f"API error: {e.status_code}")
```

**Reaction to each failure**
- A lost connection surfaces as `APIConnectionError`, and the remedy is a retry.
- Rate limiting surfaces as `RateLimitError`, and the retry should come after a wait.
- For `APIStatusError`, the handler binds the exception with `as e` and reports `e.status_code`, the status code of the API error.

**Partial responses**
- The feature has a defined behavior for an interrupted stream. An interruption can leave only part of the content, so half a garden plan may already be on screen when a handler runs. The code treats that text as incomplete.